**Q: Our chat app has a Stop button. When someone presses it, I just quit reading the stream from the Claude SDK's message thread helper. That's enough, right?**

No, you also need to end the stream, which frees the thread for the next turn. In the message threads beta of the Claude API (`message-threads-2026-08-12`, server-held conversations), the helper records a streamed response when the stream reaches the `message_stop` event. Normally you should read all the way to the end. When you stop early, end the stream like this:

- Python: leave the `with` block.
- TypeScript: leave the loop or call `abort()`.
- Go: call `Close`.
- Java, Ruby and PHP: call `close()`.
- C#: dispose of the enumerator. Leaving the `await foreach` loop does that for you.